**Q: I want to pause an MCP server for a while. Do I really need to remove it and set it all up again later?**

Removal isn't necessary. Open the `/mcp` panel in Claude Code and toggle the server off. Claude Code stops connecting to that Model Context Protocol (MCP) server, keeps its configuration, and continues to list it in `/mcp`, marked as disabled.

Your choice is recorded per project in `~/.claude.json`. It lands in one of two lists that cover separate sets of servers: `disabledMcpServers`, an opt-out list, or `enabledMcpServers`, an opt-in list for built-in servers that default to off.